A Python MCP (Model Context Protocol) server might run a loop that sleeps for a minute and then asks the client for LLM assistance through sampling:

```python
async def background_task():
    while True:
        await asyncio.sleep(60)
        await session.create_message(...)  # NOT ALLOWED
```

No client request, such as `tools/call`, is being processed when `session.create_message(...)` runs, so the call has no client request context. This design is called standalone server push. MCP never explicitly documented or recommended it, and SEP-2260, created on 2026-02-16, turned it into an explicit prohibition.